Affirmative consent tasks are a category that a human should confirm when Claude operates a desktop through the computer use tool. Three examples are accepting cookies, completing financial transactions and agreeing to terms of service. Confirmation is suggested for a second category too: any decision that might result in meaningful real-world consequences. An application can ask a person at these points before running the action.